# A conversation about a first Amazon Bedrock provider block

Priya had used the Anthropic Terraform provider with the Claude API. Her new task was Claude Managed Agents on Amazon Bedrock, so she asked Tom, who had set it up before.

**Priya:** What is the smallest block that works?

**Tom:** Three arguments. You select the platform, give the region, and give the AWS account:

```hcl
provider "anthropic" {
  platform       = "bedrock"
  aws_region     = "us-east-1"
  aws_account_id = "123456789012"
}
```

The region isn't a free choice. Pick one of the AWS regions where Claude Managed Agents is available.

**Priya:** There's no `workspace_id`. Where do the resources go?

**Tom:** On this platform `workspace_id` names an Amazon Bedrock project, and leaving it out means the project called `default`. For any other project, add its ID. Those IDs begin with `proj_`, as in `workspace_id = "proj_01AbCdEf23GhIj"`.

**Priya:** Can I have the provider make a project for my team?

**Tom:** No. It creates neither Amazon Bedrock projects nor IAM roles, so both have to come from somewhere else. It also won't verify that the project you name exists, so copy the ID carefully.

**Priya:** My old block has `organization_id` and `profile`. Do I carry those over?

**Tom:** Leave them behind. Bedrock blocks don't have those two arguments, and `api_key`, `auth_token` and `base_url` are unavailable as well. Requests are signed with AWS credentials instead. If you want a named AWS profile, the argument is `aws_profile`, which is a different thing from `profile`.